When planning an upgrade of the `anthropic` Python SDK from 0.x to 1.x, set aside time for the one step that mechanical edits cannot cover. Code that sends a single prompt string and reads back a completion loses its method in 1.x, because `client.completions.create()`, which targeted `/v1/complete`, has been dropped. The step is the port from Text Completions to Messages, and it ends with every such request going through `client.messages.create()`.